**Thread to PR: turning Slack requests into draft pull requests**

Claude Tag brings Claude into a Slack channel, where a team mentions @Claude, adds connectors to its tools, and assigns and steers tasks together. "The Claude Tag guide for startups," written by Michael Segner and Jacqueline Wibowo and dated November 13, 2026, names one common pattern "Thread to PR."

The pattern answers a problem the guide describes at fast-moving companies. Customer-facing teams collect small requests and post them in Slack. Some are overlooked there, and the rest eventually reach Linear or Jira, where they compete with hundreds of other tickets. With Claude Tag, anyone can raise an idea in a thread, technical or not. Product, engineering and GTM (go-to-market) colleagues respond in that same thread, and Claude converts the discussion into a draft pull request (PR) that reflects everyone's input.

Many of the startups the authors interviewed aimed this at "light and delight" features and at papercuts, fixes that are quick to review but would otherwise not be prioritized. Piers MacDonald, CTO of the EDI platform Orderful, put it this way: "Something that took weeks or months before just took a Slack conversation. Light features with hard-to-prove value used to get stuck in the backlog. Now they have a way out."

Claude's part can go beyond following directions. At Valence, which works with the world's largest employers and offers an AI coach called Nadia, an engineer explained in Slack how to make an urgent change that an important client had requested. Claude pointed out that the same configuration lived in two spots, so further changes were needed, and the first change alone would have been incomplete. Sameer Bansal, principal AI engineer at Valence, said: "It didn't just agree with the expert. It caught duplicated configuration, the kind of thing humans lose track of."